Ravi's Node dashboard tries to read the agent's data from every message that comes out of his loop, and it sometimes ends up rendering nothing useful. He needs a dependable test for "this is the finished, good answer."

He is using structured outputs in the TypeScript Claude Agent SDK, where a JSON Schema passed as `outputFormat` makes the result message carry validated data in `structured_output`. The pattern is to check four conditions inside the `for await` loop before touching that field:

```typescript
if (message.type === "result" && message.subtype === "success" && !message.is_error && message.structured_output) {
  console.log(message.structured_output);
}
```

The first condition selects the result message. The second and third confirm that its subtype is `"success"` and that it isn't flagged as an error. The last confirms that `structured_output` is present. The error checks matter because a run that fails validation within the retry limit ends in an error result without structured data.